**I expected only chat replies from a Claude Managed Agents session, but my log has other event types. What am I looking at?**

A session sends more than replies. Claude Managed Agents (beta) reports the session's state and the agent's progress through three kinds of events:

- Session events, for example `session.status_idle` and `session.error`.
- Span events.
- Agent events, for example `agent.message`, which carries response text.

Their type strings take the form `{domain}.{action}`, so in `session.error` the domain is `session` and the action is `error`. Events that your application sends follow the same convention, as in `user.message` and `system.message`. Webhook event types are a separate set, and some of their names differ from the stream's.